No shared AWS address can be pasted in as the issuer for Claude Workload Identity Federation (WIF), because every AWS account has its own, in the form `https://<uuid>.tokens.sts.global.api.aws`. A developer looks it up once outbound federation has been enabled, either by calling `boto3.client('iam').get_outbound_web_identity_federation_info()` in Python or by opening IAM > Account settings and copying the **Get Token Issuer URL** field. This value is the account's STS issuer URL.